**Decision guide: choosing a way to run background work in Claude Code**

*The task is large and splits across many agents.* Use a dynamic workflow. Claude Code 2.1.154 (May 28, 2026) introduced these for larger, more complex tasks: you ask Claude to create a workflow, and it orchestrates tens to hundreds of agents in the background. Run `/workflows` to view the runs.

*You want a workflow only when you mean it.* At first the word "workflow" in a prompt acted as a trigger. Version 2.1.157 (May 29, 2026) added a "Workflow keyword trigger" setting in `/config` to stop that, and made backspace right after the keyword dismiss the request, the same as alt+w. Version 2.1.160 (June 2, 2026) renamed the keyword from `workflow` to `ultracode`; asking for a workflow in your own words still worked.

*The job is a shell command.* Version 2.1.154 let you type `! <command>` in `claude agents` to run it as a background session that you can attach to and detach from. The command-line form was `claude --bg --exec '<command>'`.

*Dispatched sessions should run as a particular agent.* Version 2.1.157 made `claude agents` honor the `agent` field in `settings.json` for the sessions it dispatches. Pass `--agent <name>` to override that field.

*A session has to move between git worktrees.* In 2.1.157, `EnterWorktree` gained the ability to switch between Claude-managed worktrees mid-session. That release also left those worktrees unlocked when the agent finished, so `git worktree remove` or `git worktree prune` could clean them up.